**New to this. Where do I say which sites my sessions may call through the self-hosted Agent Proxy?**

You allow them in a Claude Tag bundle that applies to the sessions on your self-hosted runners. List every host those sessions need. Two kinds are exceptions that you leave out: the Anthropic API's host, and the Anthropic hosts that are allowed by default.

The type of entry depends on the host. One that requires signing in gets a credential, and one that doesn't gets a **Domain** entry. If you want a credential's value to stay on the proxy's side, use a secret reference for it. The self-hosted Agent Proxy is in public beta.